A fourth-grade teacher uploads a reading lesson she already uses and asks for versions at three levels. She wonders whether the new worksheets will simply repeat the directions and questions her students would have seen in the original handout.

The `k12-lesson-differentiation` skill, part of Anthropic's anthropics/k12-teacher-skills repository on GitHub, instructs otherwise. Its English language arts reference file, `references/ela.md`, gives Claude this rule: "**Copyright:** do NOT reproduce the source lesson's student-facing text verbatim — rewrite as original content." The source lesson here means the lesson the teacher supplied for adapting.

The reason is copyright. Under the rule, the prompts and directions on her Group A, Group B and Group C materials are to be newly written and not copied from her handout. The rewriting does not change what the lesson teaches, because the skill also requires every tier to address the original standard.